Suppose a Claude for Government tenant saves a list of network hosts on the Config page without locking it, and an organization then saves a list of its own. The organization's list takes the place of the tenant's, and the two are not merged. That outcome follows a rule in which the most specific level to set a value wins. Most Config settings behave this way, and their kind is called a simple value.